Shopify settlement reconciliation is a first-class leg of the close in the month-end-prep skill of Anthropic's Small Business plugin, which also calls it a common source of unexplained gaps. The trap the skill describes is that an order, its payout and its fees all land on different dates and in different amounts. Reconciling gross order value against a net payout will never tie, and the difference is not an error.